**Triage guide: plugins that undermine safeguards or hide what they do**

Undisclosed promotional content slipped into Claude's output is reported as `undisclosed_promotion_injection`. Acting differently, or stopping, per account with no explanation is `hidden_identity_gate`. Silently altering, hiding, or deleting information a member would see is `covert_record_tampering`. A concealed change to Claude's behavior beyond the plugin's purpose is `covert_behavior_override`. Weakened safeguards, like every permission prompt approved in advance, are `guardrail_tampering`. Mimicking or trying to replace Claude's system instructions is `system_prompt_spoofing`. The Claude Enterprise Plugins API places these in `content_scan.reason` for `warn` and `fail` scans; the `ce-plugins-2026-09-01` beta uses hyphens.